# Glossary: the moving parts of a dynamic workflow

These terms belong to multiagent orchestration in Claude Managed Agents (beta, header `managed-agents-2026-04-01`). They describe agents whose `multiagent.type` is `"multiagent_20261001"`, a type that Amazon Bedrock does not offer.

**Workflow.** A program written by the agent itself. It runs many agents in phases and merges what they return.

**Workflow run.** The server's background execution of that program. The authoring agent is not blocked by it: it may carry on with other work or end its turn while the run proceeds.

**Predefined agent.** An agent you created earlier and made available to runs by listing it in `workflows.predefined_agents`, with an entry such as `{"type": "agent", "id": "agent_01Lm4cV8yQ2tNs7XbKdR5h"}`. The list accepts up to 20 agents. It is distinct from `subagents.predefined_agents`, which names agents for direct delegation and has its own cap of 20.

**Inline agent.** An agent that the workflow defines. A run can draw on inline agents, predefined agents, or a mix. When you list no predefined agents, every agent in the run is inline.

**Self entry.** The list item `{"type": "self"}`, valid in either list, by which an agent names itself. On reading the agent back, the entry appears as that agent's own `id` and `version`. The exception covers only the agent itself: an agent that has `multiagent` set cannot be placed in either list of a different agent.

**Session event stream.** The stream on which run events arrive, and the first place to look when following a run.

**Session thread.** The place where one agent does its work. Each agent in a run gets one, each thread carries an event stream of its own, and you can list, read and stream threads.